**Sending a token from a file to one host**

To have Claude Code's self-hosted Agent Proxy read an API token from disk and send it to `api.example.com`, write two fields under a name of your choosing:

```yaml
example-api-token:
  material: file:/etc/agent-proxy/secrets/example-api-token
  allowed_hosts: [api.example.com]
```

The value's location goes in `material` and the destination in `allowed_hosts`. The top-level name is the id, limited to 256 letters, digits, `.`, `_`, and `-`. Together they make one entry in the proxy's YAML secrets file.